**Security and privacy in Personal Finance in Claude**

Personal Finance in Claude is an Anthropic feature, announced on November 5, 2026, that answers money questions from a user's connected bank and card accounts. Anthropic's account of its security and privacy covers four matters: how a connection is made, what data it exposes, how conversations are treated, and how access ends.

A connection depends on Plaid, a service that connects apps to banks. Accounts are linked only once the user personally signs in to their bank through Plaid. That is where the user agrees to Plaid's terms and approves read-only access for Claude. Because the sign-in happens there, Claude neither asks for the bank password nor sees it.

The data exposed is limited to the accounts the user chooses to connect. For those, Claude sees up to two years of transactions, along with balances and credit limits. It also sees identifying details: the name of the bank and each account's name, type, and last four digits.

Treatment of conversations depends on where they take place. Anthropic states that chats with Claude in the Personal Finance hub aren't used to train its models. Anything a user shares with Claude outside the hub falls under that user's privacy settings instead.

Access ends when the user decides. An account can be unlinked at any time, and once it is, Claude can no longer see its data.